# Worked Example: Initialing a Three-Page PDF

Suppose a user of Anthropic's PDF Viewer plugin has a three-page US Letter document and wants their initials at the bottom right of every page. They run `/pdf-viewer:sign`, the command that places a signature or initials image on a PDF, and their initials are saved at `/path/to/initials.png`. The marks will be images only, not certified or cryptographic digital signatures.

**The image reference.** An image annotation points to its picture through the `imageUrl` field. That field takes a local file path or an HTTPS URL and does not take data: URIs, so the user's local path is acceptable. The user could also drag and drop the image directly onto the viewer.

**The position.** Coordinates are measured from the top-left corner of the page. The command gives around `x: 400, y: 700` as a typical bottom-right signature position on US Letter, so those values make a starting point.

**The call.** For initials on every page, the command has Claude batch one `image` annotation per page into a single `add_annotations` call, sent through the `interact` tool:

```json
{"action": "add_annotations", "annotations": [
  {"id": "sig1", "type": "image", "page": 1,
   "imageUrl": "/path/to/initials.png", "x": 400, "y": 700},
  {"id": "sig2", "type": "image", "page": 2,
   "imageUrl": "/path/to/initials.png", "x": 400, "y": 700},
  {"id": "sig3", "type": "image", "page": 3,
   "imageUrl": "/path/to/initials.png", "x": 400, "y": 700}
]}
```

**The check.** The command's verification step follows a placement with `get_screenshot` of the page, which Claude shows to the user. If the initials need to move, `update_annotations` adjusts their position.